**Attaching a bucket doesn't switch off Anthropic Human Review**

Linking a customer-owned Google Cloud Storage bucket to a workspace through the Admin API handles storage, and Anthropic Human Review needs its own instruction to turn off. In the Enterprise Frontier Safeguards beta, an attach that fails with `approval_required` is waiting on Anthropic's approval for that change. One that fails with `human_review_on_with_external_storage` needs the instruction added alongside the storage setting in a single request. Both values appear in `error.details.error_code`. The instruction is type `disabled` on the field `inference_data_privacy.human_review`.